**Reading a small Claude Tag sync loop in Python**

This loop reconciles one setting, `enabled`, from a configuration held in version control. It uses the Python SDK with the Claude Tag API (beta, Claude Enterprise only) and needs an Enterprise Admin API key in `ANTHROPIC_API_KEY`.

```python
import anthropic

client = anthropic.Anthropic()
channels = client.beta.organization.claude_tag.slack_channels

config = {("T01ABCD2EFG", "C05HJKL6MNP"): {"enabled": True}}

for (workspace_id, channel_id), declared in config.items():
    page = channels.list(
        slack_workspace_id=workspace_id,
        slack_channel_id=channel_id,
    )
    if not page.data:
        print("needs setup:", channel_id)
    for channel in page.data:
        wanted = declared.get("enabled")
        if channel.settings.enabled != wanted:
            channels.update(channel.id, settings={"enabled": wanted})
```

The keys of `config` are Slack's own IDs, and the lookup turns them into the `slch_` ID that the update takes. An empty list marks a missing channel, which a full sync sets up before comparing. In an Enterprise Grid, look under the Grid's ID first.

The comparison uses the value that the channel stores. A differing value is sent, and an undeclared one becomes `None`, which clears it. A sync of this kind can end running sessions or let Claude answer where it didn't before, so review the changes first.

Two settings break the pattern when the loop is extended. The reply mode, which sets how Claude takes part in a channel, can't be cleared, so send it only when the configuration declares one. If the API refuses the environment with `runner_pool_restricted`, send the remaining settings again and tell an organization owner about the difference. The resend is needed because one rejected setting means that the API stores none of them.